**How does the HubSpot token get attached to Claude Tag's requests?**

*Engineer here. I pictured the HubSpot token being added from inside Claude's sandbox when it makes a call. Is that where it happens?*

It happens outside the sandbox. For the Claude Tag HubSpot connector, a component called the Agent Proxy injects the credential at the network boundary. The credential in question is the HubSpot private app token that an admin entered in the connect form under "Claude's private app token". The connector's calls go to HubSpot's HTTP API, and the form's "Allowed websites" field is preset to `api.hubapi.com`.